Inference hooks had their status changed in the Claude Platform release notes dated October 20, 2026: they were reported as out of beta. The announcement was scoped to Claude Enterprise organizations and named no other organization type. It is separate from organization webhooks, the similarly named Admin API feature that was added in beta on the same day.